**Shell substitutions and destructive `rm` commands**

A command containing `$(…)`, backticks or `<(…)` no longer differs from its plain form when it performs a highly destructive delete in Claude Code. Starting with version 2.1.208, such a command triggers a prompt in auto mode and when Claude Code runs with `--dangerously-skip-permissions`. The changelog calls this class of command catastrophic removals and gives one example:

```
rm -rf ~
```